**OpenTelemetry defaults in Claude Code and Cowork**

OpenTelemetry export, which sends telemetry to an organization's observability stack, has different defaults in Claude Code and Cowork. Claude Code's telemetry is operational data by default, and logging prompts is a documented opt-in that an engineering team has to turn on. Cowork's export includes prompt content by default, so an organization whose policy requires it should filter that content in its collector.